**Q: Someone told me Moody's got credit memo preparation down from a 40-hour job to a couple of minutes with Claude. Did I hear that right?**

You did, according to Anthropic's Claude enterprise solutions page. It reported that Moody's cut credit memo prep time from 40 hours to 2 minutes with Claude-built agents, which it expressed as 1,200× faster. Moody's is listed as a large North American financial services company using Claude Platform, Anthropic's offering for building with the Claude API. In its own statement, Moody's said that trust becomes the standard as AI becomes the interface for decisions, and that its "decision-grade connected intelligence is key to unlocking AI for high‑stakes credit and compliance decision‑making."